# Default or limit? Choosing Claude Code managed keys

Some keys in Claude Code managed settings, the settings an organization deploys to developers' machines, only establish a starting value. A developer can still change that value with a flag, a command, or an environment variable. Before deploying one, decide whether you want a default or a restriction.

**Main model.** Deploy `model` if you only want a starting point; developers switch with `--model`, `ANTHROPIC_MODEL` or `/model`. To restrict, deploy `deniedModels`, or deploy `availableModels` together with `enforceAvailableModels` so that the model picker's Default option is covered.

**Fallback model.** A managed `fallbackModel` yields to `--fallback-model`. Either `deniedModels` or `availableModels` narrows what can be chosen.

**Permission mode.** `permissions.defaultMode` can be changed through `--permission-mode`, `--dangerously-skip-permissions`, or `Shift+Tab` in a running session. To take a mode away, deploy a key that blocks that one mode, for example:

```json
{
  "permissions": {
    "disableBypassPermissionsMode": "disable"
  }
}
```

**Effort.** `effortLevel` gives way to `--effort`, `/effort` and `CLAUDE_CODE_EFFORT_LEVEL`. For a ceiling, deploy `maxEffortLevel`, which caps the level.

**Auto-compact window.** Developers change `autoCompactWindow` with `--autocompact` or `CLAUDE_CODE_AUTO_COMPACT_WINDOW`. The limiting move is to set `CLAUDE_CODE_AUTO_COMPACT_WINDOW` in the managed `env` block; that managed value wins over the flag too. Desktop and self-hosted runner sessions follow a precedence rule of their own, so check those separately.

These five are not the only such keys. For any other, look at the **Per-session overrides** line in its settings reference entry.